Recalling and saving durable context, uploading documents, and reusing Recipes learned from completed work are the three uses given in one Claude marketplace listing. The plugin behind that listing is CoSens, whose description opens with the words "CoSens Memory and RSI". It is offered through an "Add to Claude" link on its page.